**A preinstalled SSH host is missing a Claude program or version**

Suppose an organization preinstalls Claude's programs on its SSH hosts, and one host has no Claude Code, no remote server (the SSH helper), or not the version that the user's Claude Desktop app needs. Two steps repair it: put the missing versions on that host, and confirm that each parent folder can be entered by the SSH user. On a device with the `sshHostProgramsPreinstalled` setting on, the user sees this situation as a card titled `Ask your admin to set up Claude on <host>`.